An `advisor_20260301` tool definition can carry a `caching` object that turns on prompt caching for the advisor model's own transcript. The advisor tool is in beta on the Claude API (beta header `advisor-tool-2026-03-01`) and lets an executor model consult a higher-intelligence model mid-generation. In Python:

```python
tools = [
    {
        "type": "advisor_20260301",
        "name": "advisor",
        "model": "claude-opus-5-6",
        "caching": {"type": "ephemeral", "ttl": "5m"},
    }
]
```

Every advisor call then writes a cache entry. The following call in the same conversation reads up to that point and pays only for the segment appended since.